Moderators of a hobby forum work through reported posts with an assistant on Claude Haiku 5.5 and the Messages API, all in one running conversation. Nearly all of the history is cached, so the developer assumed its length hardly mattered. Then requests late in a shift became several times more expensive.

Claude Haiku 5.5 on the Messages API has a pricing threshold at a prompt of 100,000 tokens. Past it, every token of the request costs 5 times as much, output included. Cache reads and cache writes count toward the 100,000, so a well-cached history still crosses the line.

The fix is compaction, which shortens a long conversation. The developer compacts between tasks, for instance after one report is resolved and before the next is opened, and does so while the prompt is still below 100,000 tokens.